Every dollar figure and every rule cited in a referral should be traceable to deterministic detection, not to a model's judgment. To get that property, the investigation is layered: a deterministic floor finds the patterns by screening claims against public rule sets (NCCI MUE, OIG LEIE, CMS enrollment and PFS), and the model only judges and narrates above it. This three-tier design is how Anthropic's `fraud-detection` skill, in the GitHub repository anthropics/healthcare, screens Medicare and Medicaid claims.